A user looking at a pre-populated map of a codebase or domain may want just the top-level concepts, or may want one area to stand out. For the first need, internal nodes are hidden by a preset called "Zoom out". For the second, a single area's nodes are highlighted by "Focus on [layer]". Both presets are prescribed by the concept-map template, part of the playground skill in Anthropic's Playground plugin.